For deploying to Vercel and configuring a Vercel project, the claude-automation-recommender skill's list of MCP (Model Context Protocol) servers names Vercel MCP. When the need is application performance monitoring (APM), logs and metrics, the same list points to Datadog MCP. These pairings come from `references/mcp-servers.md` in the skill, which ships in the claude-code-setup plugin of anthropics/claude-plugins-official and recommends Claude Code automations after a read-only scan of a codebase.